# Decision guide: does Claude Desktop on 3P need `api.anthropic.com`?

Several unrelated functions of Claude Desktop on third-party (3P) use `api.anthropic.com`. Before removing it from the perimeter firewall allowlist, answer each question below. One use that still applies is enough to keep the host allowed.

**Is the Claude API your inference provider?** Then the host is required. Model inference goes there, and so do the exchange, renewal, and revocation of tokens for browser sign-in.

**Are automatic updates on?** While `disableAutoUpdates` is `false`, the update feed comes from this host. Setting `updateViaUpdatesHost` to `true` moves the feed to `releases.claude.com`, and updates then no longer need `api.anthropic.com`. The binaries don't move: they still download from `downloads.claude.ai`.

**Is non-essential telemetry on?** As long as `disableNonessentialTelemetry` is `false`, the host receives Claude Code usage telemetry and serves Anthropic's list of plugins, which Claude Code checks for plugin updates. On the Gateway and Claude API providers only, it also serves Anthropic's list of MCP servers, which Claude Code reads at startup. The same setting governs the analytics events that go to `claude.ai`.

**Can Code sessions use Web Fetch?** Claude Code's Web Fetch runs a domain check against `api.anthropic.com`. The host is needed for that check unless `skipWebFetchPreflight` is `true`.

**Is Import from claude.ai enabled?** With `claudeAiImport` set and its `enabled` value `true`, `api.anthropic.com` is among the hosts used while a user signs in to claude.ai and fetches an export. The in-app **Egress** list can omit these import hosts.

After changing settings, export the allowlist again from the **Egress** section of the in-app configuration window, because it computes the list from the current settings.